A 404 from the Compliance API's retrieve or messages endpoint for a local session, paired with that session's absence from the session list, has one defined cause worth checking. Claude Enterprise organizations get exactly this behavior for a session on a user's machine when it falls under zero data retention, abbreviated ZDR. The session endpoints do not return such sessions by listing or by direct request.